Kwame, a data engineer, wants an interactive tool for configuring a pipeline with two dozen options. He changes only a few of them regularly, and he fears a cluttered screen on which every option competes for attention.

The playground skill in Anthropic's claude-plugins-official repository addresses both the look and the clutter. A playground is a single HTML file with controls, a live preview and a copyable prompt. The skill specifies a dark theme with minimal chrome, meaning little interface decoration around the content. It calls for a system font for the UI and monospace for code and values. It also names too many controls at once as a common mistake. Its remedy is to group controls by concern and hide the advanced ones in a collapsible section, which is where Kwame's advanced pipeline options would go.